**Four ways to pass a list parameter: Go, Java, C# and Rust**

Every Claude SDK released from August 26, 2026 on exposes the Admin API, which manages an organization's members, workspaces and API keys, under a beta organization accessor. The operations have the same shape in each language, but the statically typed SDKs each have their own way to carry a parameter such as `limit`. The member list shows the four styles.

Go uses a struct whose name spells out the resource path, following the pattern `anthropic.BetaOrganizationUserListParams`. The `Limit` field takes a wrapped value:

```go
params := anthropic.BetaOrganizationUserListParams{Limit: anthropic.Int(10)}
```

Go also names one method differently. Organization info comes from `client.Beta.Organization.Get(ctx)`, where Python calls `client.beta.organization.retrieve()`.

Java relies on builders, which live in the packages under `com.anthropic.models.beta.organization.*`:

```java
var params = UserListParams.builder().limit(10).build();
```

C# writes the parameters inline with an object initializer, as in `client.Beta.Organization.Users.List(new() { Limit = 10 })`. With the returned page held in a variable named `page`, the loop `await foreach (var u in page.Paginate())` auto-pages, meaning that it fetches later pages as the iteration reaches them.

Rust chains a setter onto a constructor and passes the result directly: `client.beta().organization().users().list(UserListParams::new().limit(10))`. The Admin API sits behind a crate feature in Rust, so the project first runs `cargo add anthropic --features admin`. How the call is finished decides how much comes back, because `.auto_pager()` moves through all pages and `.await` returns only one.

Java and Rust share the type name `UserListParams` but construct it differently: Java starts at `builder()` and ends with `build()`, while Rust starts at `new()`.